**T4 and T7: low-rated `canary` issues**

T4 and T7 both received low ratings in the sample refined threat model of the Claude Cookbook recipe "The vulnerability detection agent" (April 22, 2026), produced by claude-opus-4-7 with the Python Claude Agent SDK. T4 is the unchecked `malloc` return in `parse_alpha` and `parse_charlie`, which leads only to a NULL-dereference crash of a user-invoked CLI. T7 is silent truncation, because the demo program `canary` reads only the first 4096 bytes. T7 is low on its own but relevant if a scanner is put in front of the program.